**Adding a domain to a Claude Tag bundle from TypeScript**

A new domain on a Claude Tag bundle is made with a POST request to /v1/organizations/claude_tag/bundles/{bundle_id}/domains, and the result has the type `BetaClaudeTagBundleDomain`. Code written with the Anthropic TypeScript SDK sends that request by passing the bundle's ID and a parameters object to the beta `create` method of `bundles.domains`:

```ts
client.beta.organization.claudeTag.bundles.domains.create(bundleID, { ...params })
```